The `research-ci` account below is an `anthropic_service_account` for the Claude API, declared with the Anthropic Terraform provider. It sets `name`, `description`, and a `lifecycle` block. Renaming it replaces the account, and the API won't archive the old account while a federation rule still targets it, which is the reason for `create_before_destroy = true`.

```hcl
resource "anthropic_service_account" "ci" {
  name        = "research-ci"
  description = "Deploys the research team's agents from CI."

  lifecycle {
    create_before_destroy = true
  }
}
```